**Q: I assumed an MCP server gets my whole environment when Claude Desktop launches it, but my API key variable comes through missing. What gives?**

Model Context Protocol servers launched over stdio automatically inherit only a limited subset of environment variables, and the exact set depends on the platform. To provide your own variables or override the defaults, add an `env` key to the server's entry under `mcpServers` in `claude_desktop_config.json`:

```json
{
  "mcpServers": {
    "myserver": {
      "command": "mcp-server-myapp",
      "env": {
        "MYAPP_API_KEY": "some_key"
      }
    }
  }
}
```

Restart the client after changing the configuration. The limited inheritance is not unique to Claude Desktop, since the same principle holds for any stdio-based MCP client.